When one person works in the Claude Console and a colleague runs commands in AWS, the two can split the setup of Enterprise Frontier Safeguards (beta) customer-owned storage on Amazon S3. The colleague needs two things from the Console's **Connect storage** dialog: the setup file and the commands that go with it. After the colleague has finished running the file in AWS, the person in the Console goes to the dialog and clicks **Test setup**.